Ravi supports both interns and senior engineers. The interns want a working deployment quickly, while the seniors want control over load balancing. One fixed list of questions in his Claude Code slash command suits neither group.

The command-development skill in the plugin-dev plugin has a multi-stage interactive workflow template that adapts to answers, in four stages. Stage 1 uses the AskUserQuestion tool to ask about deployment basics, and the answers determine which further questions to ask. Stage 2 is conditional: if the user selected "Advanced", the command asks about load balancing strategy, caching configuration and security hardening options; if the user selected "Simple", it skips the advanced questions and uses sensible defaults. Stage 3 shows a summary of all selections and asks for confirmation. Stage 4 executes setup steps from the confirmed configuration.

With this shape, Ravi's interns pick "Simple" and go straight to the summary.